`include_inherited=true` also serves as a lookup tool in Claude's Rate Limits API, part of the Admin API. Added to the workspace list endpoint, `/v1/organizations/workspaces/{workspace_id}/rate_limits`, it returns the rate limit groups you can set limits for, including those on which the workspace has no override yet. Each returned entry carries a `rate_limit_id`, the identifier that the `POST` request for setting a workspace's limits needs in its path.